One Agent Skill comes from an outside vendor and another from an in-house team, and an enterprise admin has to approve both for deployment. Platform-level security details answer a separate question, namely whether Skills are safe in general. For these two specific Skills, the admin follows the same process regardless of author: evaluate each against the risk indicators, which are rated High or Medium concern, and complete the review steps before deploying. The two instruments are the risk tier assessment and the review checklist.